**Is there an environment variable for listing OAuth authorization servers for workload authorization grants on self-hosted Claude Managed Agents? I'd rather configure everything through env vars.**

No. That list lives in `agent_identity.wag.authorization_servers`, which is a file-only setting, so it has to go in the server's YAML settings file: `compose.config.yaml` on Docker Compose, or the `server.config` value of the server Helm chart on Kubernetes. It names the OAuth authorization servers that your server asks for an agent's access token.

Two other pieces are needed before grants work: the `agent_identity` settings and entries in `mcp.allowed_hostnames`. If the authorization server list is absent, the server won't accept new vault credentials of type `wag`, and any call made under a `wag` credential that's already stored fails.